The office manager at a small architecture studio, Greta, saw a colleague's chat prototype and asked whether all twelve staff members could use it, each with their own conversations. Her colleague suggested simply telling people to open only the chats they started.

That arrangement would rest on manners alone. The prototype is the Simple Chat App from anthropics/claude-agent-sdk-demos, a demo built on the Claude Agent SDK with a React frontend and an Express backend. It has no user authentication or authorization, so anyone can access any chat.

For production use, a developer should add both. Authentication establishes who a user is, and authorization decides which chats that user may open. Until those are in place, Greta should regard the app as the demonstration example it is and assume that any staff member using it can open another person's conversation.